A developer on a treasury team is linking a blockchain payment to a bill and assumes the account field wants the wallet that sent the funds. The tres-invoice-bill-matching skill in the TRES Finance plugin for Claude Code says otherwise. The `depositAccountId` passed to the TRES `matchApAr` mutation is an ERP integration account: the general ledger (GL) account in Xero, QuickBooks Online or NetSuite that the bill will post against, for example "Crypto Wallet – ETH" or "Cash and cash equivalents". It is not a TRES internal or wallet account.

According to the skill, the schema's foreign key is against `schema_integrationaccount`. The value lives on `ErpBill.depositAccount` for bills and on `ErpInvoice.depositAccount` for invoices, in this shape:

```
IntegrationAccountQuery { id name type value }
```

The developer passes the `id` of that integration account.